**The Environment setting and Full access in Claude Tag**

The **Environment** setting is on the **Advanced** tab of a channel's page, a workspace's page, or the **Slack** page in Claude Tag admin settings. It is where an admin pins the environment that sessions run on. Because channel sessions deny outbound network access by default, broad access comes from pinning an organization-scoped environment whose network access level is Full access. Test the change in a new thread, where a fetch that failed before succeeds if the fix worked.